Bruno leads a mobile team whose Claude Code requests keep coming back with 429 errors. So far everyone has just waited and tried again. The team uses a regional endpoint on Google Cloud's Agent Platform (formerly Vertex AI).

On regional endpoints there are two models to verify: the primary model and the small/fast model, which carries background tasks such as session title generation. Both should be supported in the selected region. Bruno can also consider moving to the global location for better availability:

```bash
export CLOUD_ML_REGION=global
```

Not every model supports global endpoints, so he checks "Supported features" in Model Garden for each one. If the trouble is quota, the Google Cloud Console is where he views current quotas and requests an increase.